# Block order around late results in Messages API async tool calls

With async tools in the Claude Messages API, one tool call can receive more than one result. The application first answers the call with a running result, which is a `tool_result` block with `status: "running"`. A further result for the same call, sent after Claude has responded again, is a late result.

Late results follow an ordering rule: they have to come ahead of any other content. Text counts as other content, and so does an image. When such a block precedes a late result, the API rejects the request with a 400 `invalid_request_error`, and the message includes this phrase:

```text
`tool_result` blocks must come before other content
```

The rejection happens before the API calls Claude.

## Message boundaries do not reset the order

The rule cannot be checked one message at a time, because the API merges consecutive `user` messages. Suppose that `messages` ends with two `user` messages in a row. The first holds only a screenshot, and the second holds only a late result. Each message looks harmless alone, but after the merge the image stands in front of the result, and the request fails with the same error. Giving the content a preceding `user` message of its own is therefore not a way around the rule.

## Two locations, two repairs

A developer who meets this error first locates the content that precedes the late result, since the repair depends on its position. The content is either inside the same `user` message as the late result, or in a separate `user` message directly before it.

This description covers direct Messages API requests. Batch processing doesn't support async tools: in a batch, a request with the wait tool or a `tool_result` block's `status` field ends with an `errored` result instead of a 400 error.